**Q: What outside tools can the ip-legal plugin hook into? And I gather I can run it without any of them, correct?**

Correct. None is required, and core features work with file access alone. The ip-legal plugin in Anthropic's claude-for-legal repository can work with these integrations:

- IP management systems: Anaqua, CPA Global, PatSnap, Clarivate
- Patent research: Solve Intelligence
- Legal research: CourtListener, Descrybe
- Document storage: Google Drive, SharePoint, Box
- Slack

During onboarding, the plugin's cold-start-interview skill has Claude check which connectors you have. The skill says that features needing a connector work when it is there, and that features without one fall back to manual.